**Linking GitHub for Claude Tag, two odd rows on Git providers: one has a greyed-out Link button, the other says "Needs permissions." Fixes?**

These are separate problems. A disabled **Link** button on **Organization settings > Git providers** means you can't link that GitHub account yet. The button's tooltip names the reason, such as your not being an owner of that GitHub organization. The person who completes a link must be both a GitHub organization owner and an Owner in the Claude organization. A **Needs permissions** status means the Claude GitHub App installation has a pending request. Click **Review permissions**, which takes you to github.com to approve it.